A QA analyst knows that old tool output was dropped during an agent run on the Claude API, but he needs to learn which files the agent could still see afterward.

The Claude Cookbook context engineering notebook (March 20, 2026) reconstructs this for tool-result clearing, which preserves the results of only the last `keep` tool uses. Its Python helper walks the assistant messages, lists every `tool_use` block in order as `(turn, name, path)` tuples in `tool_use_seq`, and splits the calls that came before the last clearing turn:

```python
last_clear_turn = clearing_events[-1]["turn"]
seq_before = [t for t in tool_use_seq if t[0] < last_clear_turn]
cleared_reads = [(t, p) for (t, n, p) in seq_before[:-keep] if n == "read_file"]
```

Reads in `seq_before[-keep:]` survive, as do reads at or after that turn. Here `clearing_events` holds the events logged from the response's `context_management.applied_edits`. Only the last event's boundary counts, so if clearing fired several times, files cleared and then re-read may be misclassified.